"Is it `oauth`, `bearer` or something else?" A developer at a solar-panel installer is storing a crew lead's Slack authorization so that an agent can post job updates, and she is stuck on what kind of login to declare. In a Claude Managed Agents (beta) vault, the store for tool credentials, an OAuth-protected MCP server (an external tool server) uses the credential type `mcp_oauth`. With the PHP SDK, it is the `type` key of the `auth` array, beside `mcp_server_url`, `access_token`, `expires_at` and the nested `refresh` array:

```php
$credential = $client->beta->vaults->credentials->create(
    vaultID: $vault->id,
    displayName: "Crew lead's Slack",
    auth: [
        'type' => 'mcp_oauth',
        'mcp_server_url' => 'https://mcp.slack.com/mcp',
        'access_token' => 'xoxp-...',
        'expires_at' => '2026-04-15T00:00:00Z',
        'refresh' => $refresh,
    ],
);
```

`$refresh` holds `token_endpoint`, `client_id`, `scope`, `refresh_token` and `token_endpoint_auth`. The keys inside `auth` are snake_case.